**Our org has Legacy ZDR, so the bucket-activation gap doesn't affect us, right?**

*I'm about to create a fresh Enterprise Frontier Safeguards workspace.*

It does affect that workspace. Until your bucket selection takes effect, Sealed Safety Data (prompts, responses, and model reasoning in Anthropic's encrypted format) might go to Anthropic-managed storage even when the organization has a Legacy Zero Data Retention (ZDR) arrangement. Send only test requests with no sensitive data until 10 minutes after the first new object appears under `slab/` or `safeguards-data/slab/`.

The carve-out in Enterprise Frontier Safeguards (beta) is narrower than you assumed. It covers an existing workspace on **Legacy ZDR** that gets its first bucket; during that period Anthropic retains no more of its data than on Legacy ZDR.